The **Block other accounts after a member signs in** switch and the **Allowed organizations** row don't appear for every organization in the Enterprise Admin Console. They show under **Desktop sign-in** on the **Connection** page only when the organization has turned the switch on at some point or already has a saved list. Where the switch is absent, administrators limit Claude Desktop sign-in with device management, by deploying the `forceLoginOrgUUID` key, or with network-level tenant restrictions.